A per-channel view of Slack cost in the legacy Claude Enterprise cost report does not assign every row to a channel. Usage recorded before channel attribution was enabled has none, some Claude Tag (Claude in Slack) usage has no channel on record, and usage outside Slack is also null. The channel appears in `slack_channel_id`, provided `GET /v1/organizations/analytics/cost_report` (Claude Enterprise plan, `read:analytics` key) is grouped by that dimension.

```bash
curl -G https://api.anthropic.com/v1/organizations/analytics/cost_report \
    -H "Authorization: Bearer $ANTHROPIC_API_KEY" \
    -d 'starting_at=2026-09-01T00:00:00Z' \
    -d 'group_by[]=slack_channel_id'
```